An analyst building question answering over financial reports now has a title, a passage and a Claude-written recap for every piece of text. She is debating which of the three should become the search vector.

The summary-indexed vector database in the Claude Cookbook guide on retrieval augmented generation (RAG), published July 2, 2024, uses all three. For each chunk (document piece), it joins the heading, the original text and the Claude-generated summary into one string and embeds that string with the Voyage AI API. The Python code builds the strings this way:

```python
texts = [
    f"{item['chunk_heading']}\n\n{item['text']}\n\n{item['summary']}" for item in data
]
```

The guide embeds them with the `voyage-2` model in batches of 128. The database then stores the embeddings along with the full metadata, summaries included, so each search result carries the entire record for its chunk.